**We'd like to try another model for a single test run on Claude Managed Agents (Java, beta API). Do we edit the shared agent and change it back afterwards?**

Leave the shared agent as it is. When you create the session, supply its `agent` value in the `agent_with_overrides` form instead of a plain agent reference. That form lets one session replace the model, the system prompt or the tools that are normally set on the agent object.

The override is limited to the session that carries it, so there is nothing to revert. An existing agent is still required, created earlier with `client.beta().agents().create()`. Look up the Java class for the override form in the Anthropic Java SDK repository or the docs, since guessing it from the JSON name is unreliable.